Each time the travel demo of Anthropic's anthropics/commerce-agents repository boots, `MemorySeeder` refills its `InMemoryMemoryStore` from `data/memory-seed.json`. That store and the itinerary extension are part of the storefront host, `api/main.py`. For the merchant side, the `/occupancy` read and the `today` block on `/overview` come from `api/merchant.py`.